The AI-Assisted Agent Generation Template in the plugin-dev plugin sets out a procedure for a generated agent that needs improvement. The author identifies what is missing or wrong, edits the agent file manually, re-validates it and tests again. Four areas are named as the focus of the edits: better-named trigger scenarios in the `description:` frontmatter field and in the body's "When to invoke" list, a more specific system prompt, clearer process steps, and a better definition of the output format.